How much control to keep is left to the scientist in one AI agent for biomedical research. Depending on the task and personal preference, a researcher can work anywhere from co-pilot mode at one end to fully automated execution at the other. Anthropic's case study calls this design flexible autonomy and describes it as a feature of Biomni, built on Claude by Stanford researchers.